**Why computer use needs post-action screenshots**

Screenshots in Claude's computer use exist because an interface action has many possible outcomes. From Claude's perspective, clicking a button could navigate to a new page, open a menu or trigger any number of other changes. The screenshot returned after the action shows which of these occurred. Without seeing the result, Claude has no way to know whether the click succeeded or what state the environment is now in.